A finance engineer is building an internal dashboard and wants a fixed list of every tier label that Claude usage analytics can carry, so that his code handles each one.

The Claude API's beta Analytics API defines these labels in the type `BetaAnalyticsServiceTier`, which has six values:

```
"batch"
"flex"
"flex_discount"
"priority"
"priority_on_demand"
"standard"
```

Two pairs share a prefix and are easy to merge by mistake. `"flex"` and `"flex_discount"` are separate values, and so are `"priority"` and `"priority_on_demand"`. His mapping should match each full string exactly rather than testing only how it begins, and it needs one entry for each of the six values, with `"batch"` and `"standard"` completing the set.